**A successful request does not prove the branch exists**

Validating a marketplace at `release/2.0` when no such branch was ever pushed still yields a successful response; the signal is `valid: false` plus a `manifest_error` reporting that the branch was not found. Sending `release 2.0` behaves differently, because a space is outside the allowed set (ASCII letters, digits, `.`, `_`, `-`, `+`, `/`), so the result is `400`. An empty string, `..`, or more than 255 characters also gives `400`. The field involved is `ref` on `validate_repository` in the Plugins API for Claude Enterprise.